# Reply to a colleague: "Legacy ZDR is on for our Foundry subscription. Is that the whole story?"

Thanks for confirming that Anthropic enabled legacy zero data retention (Legacy ZDR) on the Azure subscription we use for Claude in Microsoft Foundry. It settles one of your three questions and leaves work on the other two.

**The agent server.** You run self-hosted Claude Managed Agents. What matters is the subscription that holds the Foundry resource. Ours is the one with Legacy ZDR enabled, so the model calls your server makes are covered the same way as our other Foundry calls.

**Individual features.** Coverage is decided feature by feature. Look the feature up in Anthropic's feature eligibility table and see whether it is marked eligible. Next, confirm in the feature support list for Claude in Microsoft Foundry that Foundry offers it at all. Finally, read what Legacy ZDR does not cover, in case the feature is excluded.

**Covered Models.** This is the group of models that require 30-day data retention unless a customer qualifies to use them with zero data retention. Having Legacy ZDR on the subscription does not answer whether we qualify, so that question still goes to our Anthropic account team.

If we end up using those models with 30-day retention, skip the Claude Console steps. On Foundry the procedure to follow is the support article "Data retention practices for Covered Models": https://support.claude.com/en/articles/15425996-data-retention-practices-for-covered-models